Single-source risk, in the claude-for-manufacturing plugin's supplier-caused flag contract, arises when a part has exactly one qualified supplier and that supplier is the one implicated in the defect. The contract says that this situation is the finding, and that it is usually more urgent than the sourcing package itself. Flagging it is the third action that `supplier-quote-request` takes on receiving the flag, after checking approval and verifying the revision.